After a sales director complains about choppy audio on a client call, a support technician wants a tool that finds the Zoom meeting and shows connection quality for each attendee.

The permission to request is `dashboard_meetings:read:admin`, a Zoom classic OAuth scope that views all users' meetings information on the Dashboard. The classic-scopes reference in the partner-built Zoom plugin for Claude, in anthropics/knowledge-work-plugins, associates eight APIs with it: List meetings, Get meeting details, List meeting participants, Get meeting participant QoS, List meeting participants QoS, List meeting participants QoS Summary, Get meeting sharing/recording details and Get post meeting feedback. QoS stands for quality of service.

His tool can find the call with List meetings, see who attended with List meeting participants, and look at the director with Get meeting participant QoS. Get meeting quality scores is listed elsewhere, including under `dashboard_home:read:admin`.